**Does switching Claude models really change response time?**

*I've always assumed that the models differ in how smart they are and that speed is roughly the same across the lineup.*

That assumption is mistaken. Anthropic's models differ in performance characteristics as well as in capabilities, and model size is one of the factors that can influence latency, the time taken to process a prompt and generate output. Picking an appropriate model is among the most direct ways to make Claude API responses arrive sooner.

Work out what your use case requires in both speed and output quality, then select the model that best fits those two needs. When speed is critical, Claude Haiku 5.5 offers the fastest response times while maintaining high intelligence.